**Worked example: matching a request to Real City Map Design for Minecraft**

Suppose a Minecraft player writes, "How do I get OpenStreetMap into Minecraft? I want to walk around the town where I grew up." The steps below compare that message with the Claude marketplace listing for Real City Map Design for Minecraft, a plugin made by Pagespool.

1. **List what the plugin contains.** It has two parts. One is named `real-city-map-design-for-minecraft`. The other is "Pagespool for Arnis", and the address it connects to is `api.pagespool.com`.

2. **Compare the first sentence with the stated uses.** The `real-city-map-design-for-minecraft` component is described as being for cases where someone asks how to get a real map, Google Maps or OpenStreetMap into Minecraft. The player's question names OpenStreetMap, so it fits.

3. **Compare the second sentence.** The same description covers anyone who wants a real town, city, neighborhood, street or landmark in the game, and it mentions a hometown to walk through. The player's wish fits this condition as well.

4. **Identify the input and the claimed output.** By the listing's account, the input is the name of a town, and the output is a world with that town's real streets, houses and hills.

5. **Keep the disclaimer attached.** An accurate answer to the player would add that, as the listing states, the plugin is not an official Minecraft product and has no approval from, or association with, Mojang or Microsoft.